**True statements that still failed the grade**

Being accurate about Claude was not enough to pass the recorded end-to-end evaluation in the Claude Cookbook's RAG (retrieval augmented generation) guide of July 2, 2024. One answer from Claude 3 Haiku discussed text and code generation and tool use, which are valid capabilities, but the reference answer named question answering and text analysis, so the verdict was incorrect. Leaving out a critical item had the same result, as when a response listed two of the three regions in the reference. Both rulings came from the LLM judge, Claude 3.5 Sonnet, in a run on older models.